The claude.ai data export download link arrives by email when the export requested at **Settings > Privacy > Export data** is ready. It expires after 24 hours. A user who plans to load the export into the import wizard of Claude Desktop on third-party (3P) should download the `.zip` file from that link within the 24-hour period.